On the tablet in a climbing gym's route-setting room, staff should see the agent's suggestions as readable text. Problems belong in the log, but the current build quits on the first one and never learns how the run ended.

Two event types in a Claude Managed Agents (beta) stream cover this. With the C# SDK, a `BetaManagedAgentsAgentMessageEvent` holds content blocks, and filtering their values to `BetaManagedAgentsTextBlock` yields the text. A `BetaManagedAgentsSessionErrorEvent` gets logged through `error.Error.Type.Raw()` while the loop continues, because an idle or terminated event follows if the session gives up.

```csharp
await foreach (var e in stream.Enumerate())
{
    switch (e.Value)
    {
        case BetaManagedAgentsAgentMessageEvent message:
            foreach (var text in message.Content.Select(b => b.Value).OfType<BetaManagedAgentsTextBlock>())
                Console.WriteLine(text.Text);
            break;
        case BetaManagedAgentsSessionErrorEvent error:
            Console.Error.WriteLine($"Session error: {error.Error.Type.Raw()}");
            break;
        // idle and terminated cases end the loop
    }
}
```

`stream` is the session's open event stream.